The Completeness standard for Task 2 (Financial Modeling) of the initiating-coverage skill, in Anthropic's GitHub repository anthropics/financial-services, requires the Excel financial model to contain all 6 essential tabs: Revenue Model, Income Statement, Cash Flow Statement, Balance Sheet, Scenarios and DCF Inputs (inputs for discounted cash flow valuation). It further requires a full cash flow statement and balance sheet with all line items, and complete Bull/Base/Bear scenarios.